**I copied a check on `e.command` from my `tool.call` hook into a `tool.check` hook in my Claude Code mod. Is that where the Bash command is there too?**

The two events carry arguments in different places. In a `tool.call` hook the tool's arguments are fields of `e` itself, such as `e.command` for Bash. In a `tool.check` hook, which handles the event where Claude Code decides whether the call may run, the arguments are held in `e.input`. The Bash command is therefore `e.input.command`.

```javascript
on('tool.check', { tool: 'Bash' }, async ($, e, next) => {
  const decided = await next(e)
  if (e.input.command?.includes('git push')) {
    $.ui.log('Push requested: ' + e.input.command)
  }
  return decided
})
```

Change your check to read from `e.input`. This example only logs the command and returns Claude Code's own decision unchanged.